Whether a lesson teaches reading, writing or both decides what the worksheet looks like. Annotation prompts, comprehension tasks, a response prompt and any needed excerpts make up a reading guide. A planning organizer, scaffolded drafting space and a mentor text excerpt, when the lesson includes one, make up a writing frame. Lessons that combine the two strands put reading tasks first and writing tasks after, reducing scaffolds as differentiation rule R7 prescribes. These three formats are set by the English language arts reference of the `k12-lesson-differentiation` skill.